Keeping the 1M-token context and 128K max output of Claude Opus 4.6 does not require paying its $5 / $25 per million input / output tokens. One current model offers those limits from $0.10 / $0.50 with knowledge reliable through June 2026, and another at $2 / $10 with knowledge reliable through October 2026. Both default to `medium` effort on the Claude API, whereas Claude Opus 4.6 defaults to `high`. They are Claude Haiku 5.5 and Claude Sonnet 5.6, respectively.